During code review at a marina's berth-booking startup, a reviewer flags what looks like a typo. One argument is named `agent` and the next is `environment_id`, and he suggests renaming them so that they match.

The code is correct for Claude Managed Agents (beta) in the Python SDK. A session is a running agent instance inside an environment, and creating one references both by ID under differently shaped names. The agent's ID goes in `agent`, and the environment's ID goes in `environment_id`:

```python
session = client.beta.sessions.create(
    agent=agent.id,
    environment_id=environment.id,
    title="Quickstart session",
)

print(f"Session ID: {session.id}")
```

Here `client` is `Anthropic()`, `agent` came from `client.beta.agents.create`, and `environment` came from `client.beta.environments.create`.

The returned `session.id` is the value to keep. Both `client.beta.sessions.events.stream`, which opens the event stream, and `client.beta.sessions.events.send`, which delivers user messages, take it as their first argument.